The outage ended on Tuesday, and engineering manager Sofia still owes the company a write-up of what happened. She has opened an empty document three times. Getting a first outline down is the part that always stalls her.

The Agent SDK workshop (anthropics/agent-sdk-workshop) includes a Postmortem assistant among its agent ideas. Given an incident, this agent drafts the postmortem skeleton. The stated output is a skeleton, which is the starting structure Sofia lacks.

Three tool categories go into it, `ops`, `knowledge` and `memory`, along with the `researcher` and `writer` sub-agents. Since the Postmortem assistant is grouped with the ideas that the workshop's existing tool library supports, Sofia or one of her engineers can build it without creating an additional tool.